**Q: One async tool of mine returns long logs. Can I count on context editing to sweep them out after the job completes?**

No. Context editing is supported with async tools on the Claude Messages API, but the tool result clearing edit, `clear_tool_uses_20250919`, leaves every async call and all of its results in place. That stays true after the call has ended, so the finished job's logs remain in the prompt.

Those leftovers can also affect prompt caching. They can keep the prompt over an `input_tokens` trigger, which is the default. Each new ordinary tool result can then cause an older one to be cleared, which invalidates the cache each time. Setting `clear_at_least` makes the clearing happen in larger batches.